**Shared and per-shell connections in `mcpdo`**

Open an MCP server connection in one terminal with the experimental MCP Inspector client `mcpdo`, and a second terminal can use it, because every shell talks to the same daemon by default. A shell that needs separate connections needs its own values for two variables, `MCP_INSPECTOR_DAEMON_DIR` and `MCP_INSPECTOR_DAEMON_TOKEN`. Don't treat the separate daemon as a security boundary against other processes under your user account. The command that exports both variables into the shell is `eval "$(mcpdo private)"`.